An engineering lead at a company on the Team plan, Hannah, sent two Claude Code links to a new hire. One, from a cloud session, wouldn't open for him. The other, from a session on her laptop, opened fine, even though he hasn't been added to the repository yet.

On Enterprise and Team plans, a shared Claude Code session has two visibility options, **Private** and **Team**, and other members of the claude.ai organization may be able to open a session set to **Team**. For a cloud session, recipients also need access to each of its private repositories through their connected GitHub account, which explains the first link. A Remote Control session differs: members without repository access may be able to open its link.

The new hire needs a connected GitHub account that can read each private repository before the cloud session opens for him.